**`tool_choice: {type: "auto"}` as the replacement for forcing**

`{type: "auto"}` is the `tool_choice` value to adopt on Claude Fable 5.2 wherever code used `{type: "any"}` or `{type: "tool", ...}`, both of which return a 400 error. Pair it with an explicit instruction in the `user` turn naming the tool, and set `strict: true` on the tool so the call matches its schema. JSON outputs are the alternative when only schema-valid JSON was wanted. Organizations using customer-managed encryption keys get neither strict tool use nor JSON outputs on this model; they keep `auto` and the instruction and validate tool input in their code.